**Q: Can the model call tools during an MCP sampling request? I added tool definitions to mine and the client answered with an error.**

It can, under one condition. The Model Context Protocol's `sampling/createMessage` request, in which a server asks the client to sample an LLM, has an optional `tools` parameter: an array of `Tool` objects that the model may use during generation. It works only with clients that declare `ClientCapabilities.sampling.tools`. If `tools` is provided and that capability is not declared, the client MUST return an error.

Check the client's declared capabilities first, since a missing declaration produces exactly the error you describe. Send `tools` only when the capability is there. Sampling is deprecated as of protocol version 2026-07-28 (SEP-2577), though it stays in the specification for at least twelve months.